Kustomize and `kubectl apply` carry a certificate requirement when you use either one to install the MCP tunnel stack for Claude Enterprise: you must use your own certificates, and specifically your own server certificate. In practice, you create the certificate authority (CA), an Owner or Primary Owner adds it in claude.ai, and you issue and renew the server certificate for the stack's proxy. Neither a setup token nor "your own CA" alone meets this requirement.